An office manager named Priya vented to Claude about a rough month, and a notice with support options popped up. She hesitated over it for several minutes, unsure whether clicking a link, or ignoring it, would count against her account.

Neither would. The notice is Claude's crisis support banner, which offers resources such as helplines or a safety plan tool when a conversation touches on topics that may relate to emotional distress, suicidal thoughts, or self-harm. Priya alone decides whether to use them, and her account faces no consequences based on that decision. If the banner seems beside the point, she can simply dismiss it. Anthropic would rather offer support when it isn't needed than miss a chance to help someone who could use it, so a banner that feels irrelevant is nothing to worry about.